A data analyst at a publishing house wants a chart of Claude use for September 2026. He set the end of his range to September 30 and found that day missing from the result.

The Get Activity Summaries endpoint in the Claude API's beta organization analytics (`GET /v1/organizations/analytics/summaries`, for Claude Enterprise organizations, with a `read:analytics` key) includes `starting_date` but excludes `ending_date`. To cover all of September, he ends the range on October 1:

```bash
curl -G https://api.anthropic.com/v1/organizations/analytics/summaries \
    -H "Authorization: Bearer $ANTHROPIC_API_KEY" \
    -d 'starting_date=2026-09-01' \
    -d 'ending_date=2026-10-01'
```

The `data` array then holds one entry per day, September 1 through September 30. Each entry is a `BetaAnalyticsSingleDayActivitySummary` object, and entries arrive in ascending date order, so he can plot them without sorting.